Organizations that use Jamf, Iru (Kandji), Intune or Group Policy can distribute Claude Code settings as enterprise-managed policy through those tools. Deployment templates for this purpose are provided in the anthropics/claude-code repository. From the settings examples in `examples/settings`, the path to the templates is `../mdm`, which is the repository's `examples/mdm` folder.